**Two approvals before a vendor is paid: the ap-processor skill**

Anthropic's Small Business plugin, published in the GitHub repository anthropics/knowledge-work-plugins, includes a skill called ap-processor. One of its reference files, `small-business/skills/ap-processor/reference/payment_run.md`, is titled "Payment Run." It covers how the skill proposes which vendor bills to pay and the approval gate that stands in front of any payment.

The file separates two decisions. At the *coding gate*, the owner approves staging coded bills as unpaid bills, which is a bookkeeping step. At the *payment gate*, the owner approves paying specific bills out of an account on a given day. Each gate has its own question, and the file gives a sample of each:

1. Coding gate: "Stage 19 bills totaling USD 41,208 as unpaid bills in QuickBooks?"
2. Payment gate: "Pay these 11 bills, USD 22,140 out of the operating account on Thursday?"

Merging the two is, in the file's words, "the single worst thing this skill could do." Its reasoning is that an owner who agrees to bookkeeping has not agreed to money leaving. Claude is therefore told to ask twice in every case. That holds even when the owner says to just handle it; in that situation Claude is to explain once why the second question still gets asked.

A further rule governs the order of the request. The total dollar amount is to be stated before the question, not after it, because the amount is what the owner is actually deciding.